**Q: I turned on `async_tools` for an `anthropic_beta_deployment` a while ago. To switch it off I just delete the attribute from my Terraform config, right?**

That won't turn it off. Removing `async_tools` keeps the current value, so you must explicitly set it to `disabled`. In the Anthropic Terraform provider, this optional argument controls whether the agent can keep working and respond to messages while its tool calls run, and it applies to each session created from the deployment. A new deployment defaults to `disabled`. One warning for turning it on: with `enabled`, the request gets a 400 if a model that the agent can use does not support async tools.